**`cache_control` breakpoints in a thread started from params**

`cache_control` breakpoints, the prompt caching markers on content blocks, are sent unchanged when you start a message thread from the SDK helper's params. The params hold the helper's fields and full conversation, and the new thread sends each message exactly as you supplied it. The limit is 4 breakpoints, so count them before starting. This differs from a replay or a fork's first turn, where the helper leaves out the breakpoints of earlier turns. Message threads are a Claude API beta (`message-threads-2026-08-12`) for server-held conversations.